**Q: What will I actually see before Claude changes anything when matching a transaction to a bill in TRES? I don't know our internal database IDs, so I'm worried I won't be able to check it.**

You won't need them. The `tres-invoice-bill-matching` skill in the TRES Finance plugin for Claude Code has Claude show a summary table with five rows: Transaction, Invoice/Bill, Payment account, Align fiat, and Sync to ERP after match. The table uses human-readable values only, such as the truncated transaction hash (`0xabcd…1234`), the deposit account's name, and the invoice or bill number or the customer or vendor name. Internal IDs (`subTxId`, `depositAccountId` and the database `entityId`) are kept for the mutation payload. When reporting results afterward, Claude is likewise told to use the truncated hash and the account name.